Selection menus are where Hana, a technical writer who uses a screen reader, gets stuck in Claude Code. She presses the down arrow, a highlight shifts somewhere on screen, and she ends up counting key presses to guess which choice is selected.

Claude Code's screen reader mode does away with the moving highlight. In this mode, which requires version 2.1.181 or later and starts with `claude --ax-screen-reader`, a menu is presented as a numbered list. Hana hears every option as its own numbered line, types the number of the one she wants, and presses Enter. To pick the second option, for example, she types `2` and presses Enter. A yes-or-no prompt works in a similar way: she types `y` or `n`, then presses Enter.